The Android Video SDK versioning reference in the partner-built Zoom plugin for Claude gives advice that covers both the client and the server side of an integration. Its first compatibility note reads: "Keep app and backend token logic aligned with the same Video SDK release family." The Android app and the backend code that handles tokens should therefore target one family of Zoom Video SDK releases.